**JSON came back and it looks complete. Parse it right away, or check something else first? Model is Claude Sonnet 5.6.**

Look at `stop_reason` before you touch the content. For structured outputs and strict tool use on Claude Sonnet 5.6, the stop reason decides what your code may do with a response:

- `end_turn`: the only case in which you use the JSON output.
- `tool_use`: the only case in which you run the tool calls.
- `schema_enforcement_failed`: the response didn't match your schema. Throw it away and send the request again, with a cap on the number of retries.

Any other stop reason, such as `max_tokens`, doesn't qualify, however finished the text appears. On Amazon Bedrock, a schema mismatch arrives as an error in place of the `schema_enforcement_failed` stop reason.